# Worked example: following a spreadsheet through a Chat conversation

Mara uses Chat in Claude Desktop on third-party (3P). She attaches `sales.csv` and asks Claude for a summary table.

**The conversation is recorded.** Chat is stored the same way as a task. A session state file under `local-agent-mode-sessions/` records the conversation, and a working directory holds the transcript, the session audit log, `uploads/`, and `outputs/`.

**The attachment lands in `uploads/`.** It arrives as a copy or, where the filesystem allows, as a hard link. Mara fixes a typo in her original file while the chat is open. With a hard link, that edit can be visible to the conversation.

**The analysis runs.** Claude uses the advanced file analysis sandbox, which can write only to this conversation's `outputs/` directory, so the table is saved there. The sandbox isn't necessarily offline: its commands can reach the hosts listed in `allowedEgressHosts`.

**Some content leaves the device.** Inference requests carry the conversation to the configured provider. Depending on configuration and use, content can also leave through web search queries, permitted web access, sandbox network access, connector tool calls allowed by `toolPolicy` and Mara's approvals, and the hooks and mods of loaded plugins. The remaining routes are telemetry to the organization's collector (with content capture enabled), exported zip files (with export turned on), administrator copies, and memory dumps that Windows Error Reporting can upload.

**Cleanup.** Deleting the session state file and the working directory removes the transcript, audit log, uploads, and outputs together.